Recommendations drawn from the songs a person loves and plays most often are one of the features a Claude user gets by adding the Melon plugin from the Claude marketplace. Finding music is another: Melon charts and trending keywords serve as ways to search for both songs and playlists. Someone who wants to know more about a particular artist, album or track can also browse detailed information on it through Melon, which its listing says runs in Korean only at present.